**Q: With the 2025-11-25 MCP tasks, why couldn't I just stick a `task` parameter on every tool call?**

The rules forbade it, and SEP-2663 (created 2026-04-27) calls that handshake fragile. The experimental Model Context Protocol (MCP) `2025-11-25` tasks feature had two layers of declaration. A method-level capability, `tasks.requests.tools.call`, said that `tools/call` MAY be task-augmented. A tool-level `execution.taskSupport` field said whether a particular tool accepted the augmentation. Clients opted in by passing `task`, but MUST NOT include it when the method or tool lacked task support. A client therefore had to call `tools/list` first to learn which tools qualified, and could not handle all tools the same way. SEP-2663 describes this as confusing, implicit, and easy to get wrong.